The USAFacts Government Data Connector's listing in the Claude marketplace offers five prompts for users who are not sure where to start:

- "What's the national debt, and how fast is it growing?"
- "How does unemployment in my state compare to the national rate?"
- "What's actually driving inflation right now... rent, groceries, or something else?"
- "Where does federal spending go, and which agencies spend the most?"
- "How is the population in my state changing?"

The connector links Claude to government data organized and maintained by USAFacts.